On a Tuesday afternoon, the developer who runs IT for a sailing-gear wholesaler sees **Encryption key configured.** in claude.ai and clicks **Done**. He has two open questions: does the company's Azure key now cover last year's work in Claude Enterprise, and is anything left to do?

What he added is a customer-managed encryption key (CMEK) held in Azure Key Vault. On Claude Enterprise, that key protects data written from the time it was added onward, so his notes should give Tuesday afternoon as the starting point and not claim coverage of earlier data.

One task remains. Adding the key turns off or changes some features for everyone in the organization, so he should tell the wholesaler's users which features changed. The addition is permanent, and deleting the key in Azure would leave Anthropic unable to recover the data it protects.